# Worked example: counting Claude API requests in a LlamaIndex sub-question query

LlamaIndex's `SubQuestionQueryEngine` answers a question that spans several documents by breaking it into simpler sub-questions. The Claude Cookbook notebook "SubQuestionQueryEngine" (published March 1, 2024, written in Python) configures Claude Opus 5.5 (`claude-opus-5-5`) as the LLM and gives the engine two tools: `uber_10k` for Uber's 2021 10-K filing and `lyft_10k` for Lyft's. With `query_engine_tools` holding those two tools, the query is:

```python
sub_question_query_engine = SubQuestionQueryEngine.from_defaults(
    query_engine_tools=query_engine_tools
)
response = await sub_question_query_engine.aquery("Compare the investments made by Uber and Lyft")
```

With the root logger at `INFO`, every request to the Claude Messages API prints this line:

```
HTTP Request: POST https://api.anthropic.com/v1/messages "HTTP/1.1 200 OK"
```

The recorded log can be tallied in three steps.

1. **Request 1** comes before `Generated 4 sub questions.` The questions are then listed with two for `uber_10k` first and two for `lyft_10k` after them.
2. **Requests 2 to 5** each precede one sub-answer. The four sub-questions are answered separately, and each answer starts with the name of the tool behind it, either `[uber_10k] A:` or `[lyft_10k] A:`.
3. **Request 6** follows the last sub-answer and comes before the final response is displayed.

The total is 1 + 4 + 1 = 6 requests for a single `aquery` call.

The sequence of answers does not mirror the sequence of questions. The questions ran Uber, Uber, Lyft, Lyft, while the answers were logged as `uber_10k`, `lyft_10k`, `uber_10k`, `lyft_10k`. The second answer in the log therefore belongs to Lyft, although the second question was about Uber.